The co-owner of a catering company has two ledgers connected to Anthropic's small-business plugin. She knows that only one should supply the revenue total. Her questions are where she gets to say which one, and whether she must repeat herself with every request.

The chosen connector is called the source of record: the one place that single figures such as cash balance, revenue total or AR are taken from. The plugin's `shared/connector-neutrality.md` says the owner names it through the router's Step 5 multiple-choice question. The router is the part of the plugin that picks a skill from a plain-English request. Her answer sticks for the session, and it can be stored in the business context, the plugin's stored information about her business. The choice is hers because ledgers are peers, and no skill may treat one as the default or primary.